The weekly tally at a translation agency looks too low. Its Python script counts the documents stored on Claude Platform, and the number falls short of what the team has uploaded. The script reads:

```python
count = len(client.files.list().data)
```

The cause is `.data`. On the result of the Files API's list call, `.data` holds the first page only. The Python SDK auto-paginates, meaning that it fetches the following pages itself, when the result is iterated directly:

```python
import anthropic

client = anthropic.Anthropic()

count = 0
for f in client.files.list():
    count += 1
print(count)
```

This loop covers all pages with no hand-written paging code. Keep `.data` for cases where the first page is all that is wanted. Listing files is free. `client.files` takes no beta header and requires SDK 0.124.0 or later, and the Files API is not available on Amazon Bedrock or Google Vertex AI.